Marisol runs developer tooling at a logistics company. She changes company-wide Claude Code rules often and wants those changes scripted in TypeScript, but she cannot tell where in the client such calls live.

The Anthropic TypeScript SDK (anthropic-sdk-typescript) puts an organization's Claude Code managed settings under `client.beta.organization.claudeCode.managedSettings`. The `beta` segment matters, because this is a beta namespace. Three sub-resources hang off it, and each maps to a path under `/v1/organizations/claude_code/managed_settings/`:

- `configuration` maps to `.../configuration`.
- `rbacGroups` maps to `.../rbac_groups`, for settings held per RBAC (role-based access control) group.
- `rbacGroupDefault` maps to `.../rbac_group_default`.

Marisol's script can start by reading from each one, with `params` standing for the request parameters:

```typescript
await client.beta.organization.claudeCode.managedSettings.configuration.retrieve({ ...params });
await client.beta.organization.claudeCode.managedSettings.rbacGroups.list({ ...params });
await client.beta.organization.claudeCode.managedSettings.rbacGroupDefault.retrieve({ ...params });
```